**Troubleshooting: Claude Fable models don't appear**

*Symptom:* Claude Fable 5.2, Fable 5.1, or Fable 5 is missing when you try to choose it. In Claude on the web, Claude Desktop, and Claude Mobile, the models are listed in the model picker as "Fable 5.2," "Fable 5.1," and "Fable 5."

**Check 1: your plan.** The Free plan has no Fable models. All three are available on Pro, Max, Ultra, Team, and Enterprise, and they work the same way as one another on any given plan.

**Check 2: your Claude Code version.** Each model has its own minimum version:

| Model | Minimum Claude Code version |
|---|---|
| Fable 5.2 | 2.1.321 |
| Fable 5.1 | 2.1.255 |
| Fable 5 | 2.1.170 |

An installation at 2.1.260, for example, meets the requirement for Fable 5 and Fable 5.1 but is too old for Fable 5.2. Updating to 2.1.321 or later satisfies all three.

**Check 3: Claude Desktop, if you use Claude Cowork.** Fable models in Cowork require the latest version of Claude Desktop, so update the desktop app.

**Check 4: your organization's settings.** On Team and Enterprise plans, an owner controls which models are available. A member with a paid seat and current software can still be missing a Fable model because the organization hasn't enabled that one. On Enterprise plans in particular, Fable 5.2 starts out off until an admin enables it; seven days after launch it is added to roles that have any Fable model enabled, unless an admin opts out first. If the first three checks pass, ask an owner or admin whether the model is enabled.